The morning after a one-setting device profile went out, Jun's help desk heard two complaints from Claude Desktop on 3P users: WSL sessions in Code were unavailable, and shell commands could no longer reach the network. The MDM profile contained only `remoteFileDownloads`, the key that controls file downloads from SSH hosts and WSL.

Set alone in an MDM profile, that key marks the device as managed, which explains both symptoms. WSL sessions then need a machine-wide `disableWslSessions` of `false`, so Jun deploys that value. Shell commands can lose network access until the user lists hosts in Setup, so he tells users to add the hosts they need there.

A colleague suggests adding `allowedEgressHosts` to the same profile instead. Jun declines, because `allowedEgressHosts` in that profile would replace the user's configuration.